**Calling List project attachments with cURL**

List project attachments answers a GET request with one page of a claude.ai project's attachments. This Claude Enterprise Compliance API call carries a Compliance Access Key in `x-api-key` and the header `anthropic-version: 2026-10-21`:

```bash
curl --fail-with-body -sS -G \
  "https://api.anthropic.com/v1/compliance/apps/projects/claude_proj_01KGp4eZNug9ri4kE35RSppq/attachments" \
  -H "x-api-key: $ANTHROPIC_COMPLIANCE_ACCESS_KEY" \
  -H "anthropic-version: 2026-10-21"
```

The body has three top-level fields: `data`, `has_more`, and `next_page`. While `has_more` is `true`, repeat the request with the `next_page` token as the `page` parameter.